Oskar maintains the Kubernetes ingress for a retailer. He applies a house rule that bounces every request to the canonical hostname, and soon developers report that Claude Code won't sign in and that existing sessions fail to renew.

The rule is catching traffic meant for the Claude apps gateway. Claude Code doesn't follow redirects on requests to the gateway's device-authorization and token endpoints. An ingress rule that redirects those requests therefore breaks both sign-in and token refresh.

Host canonicalization is one example of such a rule, and an HTTP-to-HTTPS rewrite at the ingress is another. Oskar needs to review the load balancer and ingress rules in front of the Claude apps gateway and make sure that none of them redirects requests bound for the device-authorization or token endpoints.